AI Agents for GoHighLevel, a MakeBox plugin in the Claude plugin marketplace, is not limited to AI agents. According to its listing, the plugin gives access to all MakeBox tools for GoHighLevel, which amount to more than 700 actions. The listing names contacts, conversations, calendars, deals, workflows, invoices, emails and social posts among the areas that these actions cover, and says there are more.